**Prompt review in a Claude Sonnet 5.6 migration**

Prompt review is a recommended step when moving to Claude Sonnet 5.6, because instructions that were written for a different model can work differently on this one. Timelines deserve specific attention. Request one explicitly if the application needs it, and state who will carry out the work. Given a task, Claude Sonnet 5.6 usually bases its time estimates on the assumption that it will do the work itself.